A clinical study may stop before its planned end because of its own results, either serious adverse events whose rate or severity goes beyond acceptable risk or an interim analysis demonstrating futility. It may stop because too few participants enroll in a reasonable time, or because new outside data makes it obsolete or unethical. FDA or another regulator can request the stop, and the sponsor can choose it on business, financial or strategic grounds. These six grounds make up the early termination list in subsection 10.2 of the clinical-trial-protocol skill, which Anthropic publishes in its anthropics/healthcare GitHub repository.